A support engineer called Ravi receives a screen recording from a customer. The company's desktop app opens its Zoom meeting window normally, yet the user never gets into the call. Everything looks fine until the moment of entry.

This symptom has its own branch in the fast decision tree of the Meeting SDK Electron preflight runbook, a file in the Zoom plugin of Anthropic's knowledge-work-plugins repository. When the UI loads but cannot join, the runbook points to a wrong role, ZAK or password field, or to invalid meeting data. A ZAK is the credential the runbook lists for host start flows when needed.

Ravi asks the developers to check what the Electron app passed for that attempt: whether the role matched the user, whether the ZAK and password fields were right, and whether meeting data such as `meetingNumber` was valid.